**Giving one member a different limit, then undoing it**

Sometimes one person in a Claude Enterprise organization should have a usage credit limit that differs from the one they inherit. Sending `POST /v1/organizations/spend_limits` fixes that person at a chosen limit, and the inherited value stops applying to them. Once the entry is removed with `DELETE /v1/organizations/spend_limits/{spend_limit_id}`, they fall back to their seat tier, group or organization default. This mechanism is the per-user override of the Claude Enterprise Admin API, a public beta limited to Enterprise plans that have usage credits enabled.